**Q: Our frontend and backend live in separate repos. Can a single Claude Code cloud session in Claude Desktop work on both, and where would I pick them?**

Yes, cloud sessions support multiple repositories. Where you choose them depends on which layout your Code tab shows:

- **Current layout:** select a cloud environment first, then choose the repositories in the row under the prompt box.
- **Earlier layout:** choose them above the prompt box. To add another repository, click **+** beside the one that's selected.

For a cloud session, you select repositories instead of a project folder, so pick your frontend and backend repos before sending the first message.